**Hi! My research assistant collects PDFs, fetched web pages and container uploads during long sessions. If I compact, the summary keeps references to all that so Claude can reopen it later, right?**

No, plan on losing that material. On-demand compaction on the Claude API (beta, header `compact-2026-09-04`) replaces the summarized messages with a `compaction` block holding a text summary. Four kinds of content can't be carried by it:

- images
- documents
- `container_upload` blocks
- fetched URLs

Any of these inside the summarized messages are gone once the block takes their place. If a later turn still depends on one, supply it again after compacting: re-upload the file, or restate the content you need in a new message.